A QA engineer at a virtual events company is writing a checklist for the next time the team updates the Zoom meeting component in its Unreal app. She wants to know what could have shifted between releases. The Unreal Reference Map, a file in the Zoom plugin for Claude in Anthropic's knowledge-work-plugins repository, names two "Drift Signals to Watch" for the wrapper, the Unreal layer of Zoom's Meeting SDK.

The first is version lag: the wrapper's version can trail the latest native platform SDK versions. The second is changed Blueprint node names or signatures across Unreal wrapper releases.

Her checklist gets one line for each. She compares the wrapper version with the latest native platform SDK versions, and she checks the names and signatures of the Blueprint nodes that the app uses against the new wrapper release.